An AI agent that needs a phone line of its own can get one through a connector in the Claude marketplace, meaning an integration that hands Claude tools for working with an external service. The listing sums up its purpose in a short tagline, "Phone numbers for AI Agents". The product behind that tagline is called AgentPhone.